**One user profile per customer organization**

The user profile, a developer's record for a customer, maps to exactly one Claude organization in Linked billing (beta, Claude API). Inside a given app, an organization links to at most one profile, and a profile to at most one organization. Teams that share an organization therefore share a profile, while teams with separate organizations need one profile per organization. Developers who keep a profile for each person, or who resell API access, create a different kind of profile.